After adding a hook to a Claude Code settings file, you can confirm the configuration by finding the hook in the list beneath its event name. A hook added for the `Notification` event, for example, appears under `Notification`. That list is the hooks browser, which you leave with `Esc` to return to the CLI and open by entering `/hooks` at the prompt.